# Worked Example: Caching a Summarization Conversation with Claude Haiku 4.5

An application built on the Claude API asks Claude Haiku 4.5 to summarize a long document and then refine the result. It uses prompt caching, which stores Claude's processing from a first request so that later requests can read it back faster and more cheaply, provided they resend identical content.

**Placement A: breakpoint on the first block.** The request has a "Summarize this" block holding the document, followed by a "Focus on" block. The cache breakpoint (`cache_control` set to `{"type": "ephemeral"}`) is on "Summarize this". Claude caches its work through that block, and the "Focus on" block that follows is processed normally, uncached.

**Placement B: breakpoint on a later message.** Now the conversation has three messages: the user's summary request, Claude's assistant reply, and a user message beginning "Focus the summary on". With the breakpoint on that last user message, the cached content spans all three messages, including the assistant turn. A follow-up request that repeats them reads the cached work for the entire context.

**A small edit.** Suppose the follow-up adds "please" to the opening request. The content before the breakpoint no longer matches, so the cache is invalidated and Claude processes everything again.

**Length.** Claude Haiku 4.5 caches content only when it is at least 4,096 tokens long, and the minimum differs for other models. The count covers all cached messages and blocks added together, so in Placement B the three messages reach the threshold jointly.